**January 8, 2027 and September 14, 2026: two retirement dates**

September 14, 2026 was the day one Claude model was retired on Vertex, and January 8, 2027 was the date given for its retirement on Bedrock. Claude Code started warning about this on December 18, 2026, in version 2.1.353, and pointed users to `/model` for switching. The model in question is Claude Opus 4.1.